`pg_restore` won't read the file that a ski resort's developer handed it. The file, named like `cma_server-<old-version>.dump.age`, is the database backup for the resort's guest-question agents on self-hosted Claude Managed Agents.

The backup is encrypted and must be decrypted first. That takes the backup key, `cma-backup.agekey`, which was created together with the backup file when the database was backed up. It also takes the `age` encryption tool, version 1.4.0 or later. The restore commands decrypt with:

```bash
age -d -i cma-backup.agekey cma_server-<old-version>.dump.age
```

Both file names are replaced with the real paths to the key and the backup. In the restore, this command's output is piped straight into `pg_restore`, which loads it into a second database. The developer's next steps are locating the key, confirming the `age` version, and rerunning the load with the pipe in place.